# Decision Guide: Choosing How to Set a Value in the Anthropic Go SDK

Requests to the Claude API from Go are built as typed structs. The Anthropic Go SDK offers several ways to control what a field serializes to, and the right one depends on what you want in the JSON. In the snippets, `p`, `Point` and `FooParams` are illustrative names.

**An ordinary optional value.** Most optional primitives are of type `param.Opt[T]`. Build them with `anthropic.String(string)`, `anthropic.Int(int64)` or a similar constructor. To send a deliberate zero, write `anthropic.Int(0)`, since an untouched field is omitted.

**A JSON `null`.** Pick the helper by field type: `param.Null[T]()` replaces a `param.Opt[T]`, and `param.NullStruct[T]()` replaces a struct `T`.

```go
p.Name = param.Null[string]()
p.Point = param.NullStruct[Point]()

param.IsNull(p.Name)  // true
param.IsNull(p.Point) // true
```

**A body field that doesn't conform to the struct.** Call `.SetExtraFields(map[string]any)` on the request struct. An extra key wins over a struct field with the same key. For security reasons, pass it trusted data only.

```go
p.SetExtraFields(map[string]any{"x": 0.01}) // float instead of int
```

**A custom value in place of a whole struct.** Use the generic function `param.Override`.

```go
custom := param.Override[anthropic.FooParams](12) // number instead of object
```

**Parameters restored from JSON you saved earlier.** Choose `param.SetJSON`, which attaches raw JSON to a parameter value and needs SDK v1.20.0 or later. `param.Override[T](any)` is the more general tool, but `param.SetJSON` is preferred for this job. It spares you from writing the type parameter, and it shows readers that the code is performing a round trip.